Action slugs in the Claude Office add-in's `access_policies` setting name the features that a statement allows or denies. `addin.access` is the kill switch that decides whether the add-in runs at all on the open document. `file.upload` decides whether a file may be attached to the conversation. `skills.authoring` covers creating, editing and uploading skills, while running admin-provisioned skills is unaffected. `thumbs` covers thumbs up/down response feedback and the follow-up prompt. `web_search` covers the built-in web search and web fetch tools and the user-facing web-search toggle, and code execution is unaffected.